**`drop_block` mode when counting tokens**

`drop_block` is the `prefix_mismatch_behavior` value that removes a thinking block failing the preserved-thinking check instead of rejecting the request. At the Claude API's `/v1/messages/count_tokens` endpoint, for models such as Claude Mythos 5.1, this produces a 200 whose token count leaves the failed block out. No `input_transformations` array (the list of affected blocks) comes back from this endpoint in any mode. It can reveal that a break exists and where, using `error` mode, but it cannot report the number of blocks dropped.